A campaign-optimization cycle that once needed 5–7 working days came down to under 24 hours, and client satisfaction scores went up by 35–40% as measured through structured client feedback cycles. These figures come from Anthropic's case study on the Milan data and AI company JAKALA. They describe the client accounts managed under JAKALA's hybrid agent model, in which agents built on Claude work alongside a human pod responsible for review, approval, and execution.